Two engineers at a logistics company disagree about their Claude-powered shipment classifier. One says changing the model should always be the last resort when cutting costs. The other wants to try different models almost immediately.

Which one is right depends on whether they have an eval, meaning a scored test of output quality. With an eval, a Claude cost-reduction search puts the model × effort walk early. That walk tests combinations of model tier and effort setting. It comes early because the eval can detect a result that is easy to miss: a stronger model running at lower effort may be the cheaper configuration.

Lacking an eval, the first engineer is correct. A model swap is then the riskiest change and belongs last, after caching, input trim, agent-loop hygiene, output, batch and effort. The classifier has labeled shipments to score against, so the team can try model and effort combinations early.